**When our Java client gets rate limited with `inferenceGeo` set to `"us"`, would retrying with `"global"` get the request through?**

Changing the value won't give you fresh capacity. The Claude API shares rate limits across all values of this parameter, so requests with `inference_geo: "us"` and requests with `inference_geo: "global"` draw from one rate limit pool. If the pool is exhausted for one value, it is exhausted for the other. Wait the number of seconds in the `retry-after` header when the 429 response has one. The parameter is named `inference_geo` in the API, `inferenceGeo` in Java and PHP, and `InferenceGeo` in C# and Go.